**Our HIPAA-enabled Claude API org refuses `code_execution`, but this side project has nothing to do with health data. Can a new workspace get around it?**

Use a separate organization rather than a new workspace. HIPAA readiness is enforced at the organization level, so a request from your HIPAA-enabled organization that includes an ineligible feature gets a `400` `invalid_request_error` such as "The requested features are not available for HIPAA-configured organizations: code_execution."

A workload that doesn't require HIPAA readiness but needs a refused feature belongs in a separate, general-purpose organization. Switching the setting off isn't an option either: once HIPAA readiness is enabled for an organization, the configuration is permanent and an administrator can't disable it.